**Do I have to write separate tool definitions for navigating, clicking, screenshots and so on to give Claude a browser?**

No. The browser use tool in the Claude API is a client toolset defined by Anthropic, meaning a bundle of related tools that Anthropic specifies and your application executes. A single entry in the request's `tools` array declares the whole bundle:

```json
{"type": "browser_toolset_20260801"}
```

That one entry gives Claude 27 member tools by default, where a member tool is one individual action in the bundle. Examples are `navigate`, `read_page`, `left_click`, and `screenshot`. Four more members become available if you enable the optional ones. Your work is to run the calls that Claude makes, not to define each action.